`previous_message_id` links one turn of a message thread to the turn before it. Message threads are a beta Claude Messages API feature. A create request stores the conversation, Claude's reply included, under the response `id`. Every later request sets `previous_message_id` to the `id` of the most recent response, so the value changes each turn. In Python, with `client = anthropic.Anthropic()` and `second` as the response from turn two:

```python
third = client.beta.messages.create(
    model="claude-opus-5-6",
    max_tokens=1024,
    messages=[{"role": "user", "content": "And what about returns?"}],
    thread={"type": "continue", "previous_message_id": second.id},
    betas=["message-threads-2026-08-12"],
)
```